Tracking recent updates for a few named users, or custodians, is done in the Claude Enterprise Compliance API by walking the whole organization's chat list with `order_by=updated_at` and picking out their chats. Filtering by user is kept for `created_at`-ordered exports. The approach to avoid starts returning a 400 error after September 22, 2026, and is already deprecated: sending `user_ids[]` together with an `updated_at.*` bound, such as `updated_at.gte`, to List chats.